To put a readable name on a blockchain address in the TRES Finance address book, two `String` values are sent: the address as `identifier` and the name as `labelValue`.

```json
{
  "identifier": "<the address>",
  "labelValue": "<the contact name>"
}
```

These are the variables for the GraphQL mutation `setCustomAccountName`. When the `tres-import-contacts` skill of the TRES Finance plugin for Claude Code runs that mutation, the selection it asks to receive is:

```graphql
accountTxsSummary {
  accountIdentifier
  displayName
}
```